Unhappy with a charge for her paid Claude plan, Ingrid, a ceramics instructor, phoned her bank and contested it. The bank's review is dragging on, so she also wrote to Claude's Support team, hoping that pushing from both sides would bring the money back sooner.

The two paths can't run together. Claude's Support team cannot process a refund while a dispute of the payment is pending, because the disputed funds are pulled back immediately. Ingrid has to choose. She can keep working with her bank until the dispute is resolved, or she can withdraw the bank dispute, which allows Anthropic to process a refund. In weighing this, she should remember that Claude plan payments are refundable only as expressly provided in the Consumer Terms of Service, where required by law, or in cases of fraud.